# Self-test: notes and messages for Claude Fable 5 agents

A long-running Claude Fable 5 agent can write in two directions besides its final answer: notes for its own future runs, and messages for the user during a run.

**1. The memory folder holds a note repeating last week's commit log, two notes on the same lesson, and one disproved note. What does the recommended memory prompt say?**
The first should not have been saved, because the repository already records it, and the same holds for anything in chat history. The pair should be a single note, updated in place. The disproved note should be deleted.

**2. What does a good note look like?**
It occupies its own file, opens with a one-line summary, and explains why the lesson mattered. Confirmed approaches belong there as much as corrections do.

**3. Months of sessions exist but no notes. How do you start?**
Prompt Claude Fable 5 to reflect on those sessions, have subagents pick out core themes and lessons, store them in a location you name, and reference that location in future.

**4. Write a definition for a tool that shows the user a message mid-task.**

```json
{
  "name": "send_to_user",
  "description": "Display a message directly to the user. Use this for progress updates, partial results, or content the user must see exactly as written before the task finishes.",
  "input_schema": {
    "type": "object",
    "properties": {
      "message": {
        "type": "string",
        "description": "The content to display to the user."
      }
    },
    "required": ["message"]
  }
}
```

**5. What does the application do when this client-side tool is called?**
It renders the input in the UI and sends back a simple acknowledgement as the tool result. The text arrives intact because tool inputs are never summarized.